Someone who opens an issue or submits a pull request about Anthropic's advisor plugin may never get a reply, and contributions are not being accepted. The reason is the maintenance status of Claude for Financial Advisors: its GitHub repository is a reference implementation that nobody actively maintains or monitors. Anthropic supplies it AS IS and offers no warranty.